**The `"default"` value of `fallbacks` on async tool requests**

`"default"`, given as the value of `fallbacks`, changes how server-side fallback in the Claude Messages API treats models that can't handle async tools. On a request with the wait tool, a running result, or a late result, the API skips any such fallback model. Skipping has a consequence to plan for. If no fallback model is left for the category of the refusal, no other model takes over and the refusal stands.